In a board-game publisher's internal portal, each Claude security item is stored as true or false. Items that are neither good nor bad get forced into "false", and the portal looks worse than reality.

A boolean is too narrow for Security posture, the claude.ai feature that evaluates a list of Anthropic's recommended controls. Every control in the list receives exactly one of four results, which the Compliance API's current-results endpoint returns in `rating`:

```python
RESULT_LABELS = {
    "passed": "Passed",
    "failed": "Failed",
    "not_attested": "Not attested",
    "descriptive": "Descriptive",
}
```

`not_attested` marks a manual control (one that a person decides) with no attestation, a person's recorded statement, in effect. `descriptive` marks a control that is not rated. `passed` can include accepted risks where the control is still missing. A four-value field in place of the boolean holds every result.